**So I joined a Zoom Video SDK session on Linux and then just keep the process alive with a while loop and a sleep call. That should be enough for my callbacks to fire, shouldn't it?**

No. According to the Zoom plugin's video-sdk/linux skill in Anthropic's knowledge-work-plugins repository, while/sleep loops don't dispatch SDK events. The process stays alive, but events from the Zoom Video SDK for Linux are never delivered to your delegate, which is the object holding your event callbacks. The skill lists a GLib main loop as required, and your application must use `g_main_loop_run()` in place of the sleep loop. For more detail the skill points to its `troubleshooting/common-issues.md` guide.